**We're pinned to Claude Sonnet 4.6 and all I know is that we're "on Microsoft Foundry." Is that enough to tell whether automatic compaction is supported?**

You also need to know the hosting variant. Threshold compaction, the beta Messages API feature that summarizes older context once input tokens reach a trigger, has different model lists on the two Foundry options. Claude Sonnet 4.6 is listed on Microsoft Foundry (hosted on Anthropic) but not on Microsoft Foundry (hosted on Azure). Three Opus models split the same way: Claude Opus 5.6, Claude Opus 4.7 and Claude Opus 4.6 are listed for Anthropic hosting and missing for Azure hosting. Find out which variant your deployment uses before relying on compaction with any of these four models.